**Migration note: what changes when you adopt Claude Models on Google Cloud (Anthropic managed)**

Setting up Claude Models on Google Cloud (Anthropic managed) produces a new Anthropic organization for your Google Cloud project, separate from any that your company already has. Sort existing dependencies into three groups before moving a workload.

**Available**

Workspaces work in the Claude Console and through the Admin API. User profiles for end-customer attribution are supported, the Rate Limits API reads your limits, and the Claude Console offers organization and workspace spend limits.

**Tied to the new organization**

Certain beta features admit only selected organizations. Using one on this offering depends on the newly created organization having its own access.

**Not supported**

- *Signing in with Claude (beta):* create the app in an organization on the first-party Claude API.
- *MCP tunnels, linked billing (beta), and workload authorization grants (beta):* none of the three is available.
- *Memory stores inside self-hosted sandboxes:* for Claude Managed Agents, run any session that uses memory stores (beta) in a cloud environment.
- *Pre-built self-hosted sandbox workers:* the ones shipped in the `ant` CLI and the Python, TypeScript, and Go SDKs don't work with this offering. Self-hosted sandboxes (beta) themselves are available, with a worker you implement against the Environments Work endpoints and the IAM roles and permissions that environments require.

As an example, a Go service that uses the SDK's pre-built worker and memory stores has two separate issues. Writing a custom worker solves the first one only, because memory stores still require a cloud environment.